**Stopping claude.ai skills from downloading into Claude Code**

Signing in to a Claude Code terminal session with your claude.ai account syncs the skills enabled for that account, and this is the default behavior. You can turn the download off. Be aware that synced skills fetched earlier can then be moved to a `.trash/` folder. Only `false` changes anything, since `true` behaves like leaving the key out. The Boolean to set is `syncClaudeAiSkills`.

```json
{
  "syncClaudeAiSkills": false
}
```